# Worked example: list-then-retrieve screens with the Anthropic Rust SDK

A developer is building an admin console in Rust with four tabs, each showing a list and a detail view. All four use beta clients of the Anthropic Rust SDK. For each tab, the question is whether the item inside the `Page<...>` that `list` returns has the same type as the result of `retrieve`.

**Memory versions tab.** `client.beta().memory_stores().memory_versions().list(MemoryVersionListParams)` calls `GET /v1/memory_stores/{memory_store_id}/memory_versions` and returns `Page<BetaManagedAgentsMemoryVersion>`. `retrieve(MemoryVersionRetrieveParams)` appends `/{memory_version_id}` to that path and returns `BetaManagedAgentsMemoryVersion`. One rendering function covers both views.

**Skill versions tab.** `client.beta().skills().versions().list(VersionListParams)` calls `GET /v1/skills/{skill_id}/versions` and returns `Page<BetaSkillVersion>`. `retrieve(VersionRetrieveParams)` calls `GET /v1/skills/{skill_id}/versions/{version}` and returns `BetaSkillVersion`, so the types match again. The tab's add button uses `create(VersionCreateParams)`, a `POST` to the list path that returns `BetaSkillVersion`. Its remove button uses `delete(VersionDeleteParams)`, a `DELETE` to the detail path that returns `BetaDeletedSkillVersion`.

**Eligibility lists tab.** `client.beta().user_profiles().eligibility_lists().list(EligibilityListListParams)` calls `GET /v1/user_profiles/eligibility_lists` and returns `Page<BetaEligibilityList>`. `retrieve(EligibilityListRetrieveParams)` calls `GET /v1/user_profiles/eligibility_lists/{eligibility_list_id}` and returns `BetaEligibilityList`. No `user_profile_id` appears in these paths. A download button uses `download(EligibilityListDownloadParams)`, which adds `/content` to the detail path and returns `ByteStream`.

**Memories tab.** Here the types diverge. `client.beta().memory_stores().memories().list(MemoryListParams)` calls `GET /v1/memory_stores/{memory_store_id}/memories` and returns `Page<BetaManagedAgentsMemoryListItem>`, while `create`, `retrieve` and `update` return `BetaManagedAgentsMemory`. This tab needs code for two types, one for list rows and one for the detail view.